**`version` on an agent update and the 409 response**

A stale `version` sent while updating an agent is one way to trigger a conflict in Claude Managed Agents (beta). The API rejects the update with HTTP status 409 and sets the inner `error.type` to `conflict_error`. That error type covers any request at odds with the resource's current state, and the stale update is one example of it. Code should recognize the case by the 409 status, since the `message` wording can change.